**Q: Total beginner here. I want to test a prompt for Claude properly, but what's the very first thing I write? Does it have to be polished?**

It doesn't need polish. Step 1 of the prompt evaluation workflow in the Claude Academy course on Claude with Amazon Bedrock is to write a basic prompt that you want to improve. Write it as a template, meaning fixed text with a placeholder where each test input goes. In Python, an f-string works:

```python
prompt = f"""
Please answer the user's question:

{question}
"""
```

Here `{question}` is the placeholder for the user's question. This draft is your baseline, the version you work from and compare later versions against. You won't know whether it is effective until you evaluate it objectively.